"Think about the guest list, think about the venue, and rethink the seating if needed." That is the prompt behind a wedding-seating planner, reused unchanged when the developer pointed the app at Claude Opus 4.5 and left thinking off. The results differ from what the developer expected, and the wording is the first place to look.

When thinking is off, Claude Opus 4.5 is particularly sensitive to the word "think" and its variants. Alternatives to try are "consider," "evaluate," and "reason through." The rewritten prompt asks for the same work in different verbs:

```text
Consider the guest list, evaluate the venue layout, and reason through
the seating before giving the final plan.
```

The advice is specific to Claude Opus 4.5 with thinking off. On Claude Opus 4.5, as on other models before Claude 5 apart from Claude Mythos Preview, omitting the `thinking` parameter leaves thinking off.